**How do I clear half-finished turns after unpausing an agent on a self-hosted Claude Managed Agents server, without archiving the sessions?**

Work as an administrator through every session of the agent that hasn't ended. Include sessions of coordinators (agents that use this one as a subagent) that aren't paused. For each session:

1. Send a `user.interrupt` event with nothing else alongside it.
2. Give it a few seconds, then read the session's status.
3. List the session's events with `order` set to `desc`, so the newest come first. In C# and Go the parameter is `Order`.

The interrupt closes open tool calls, but the agent can afterward answer an earlier message and call tools. For that reason you check the status and events, and repeat the steps when needed.